**Right name, trusted signer: what a mail certificate needs for self-hosted Managed Agents**

A mail certificate has to pass two tests for a self-hosted Claude Managed Agents server. It must cover the host name that you configured, and an authority that your server trusts must have signed it. A name mismatch is logged as `the certificate is not valid for the configured host`, and is corrected by putting a name from the certificate in `mail.host`. An untrusted signer produces `the certificate is signed by an authority this host does not trust`; obtain a certificate from a trusted authority, or make the server trust your own. Restart the server afterward.